`POST /v1/agents` creates the agent object in Claude Managed Agents: a persisted configuration whose top-level fields include `model`, `system`, `tools`, `mcp_servers` and `skills`. The SDK equivalent is `agents.create()`. A session, created with `POST /v1/sessions`, is one run that references this configuration, and it cannot be created without the ID of an agent that already exists. The order never varies: agent first, session second. Any working example for a user who has no agent yet therefore opens with the agent creation call.